A cooking-class tutor manages its own Messages API history with three habits: it refreshes the system prompt with the current lesson, swaps tools per recipe, and cuts old turns when the chat grows. On Claude Fable 5.2, any change to the content before a `thinking` block invalidates that block, and by default sending it back returns a 400 error.

An append-only history replaces all three habits:

- **Freeze at the start.** `system` and `tools` are set when the session begins and stay fixed.
- **Append changes.** New instructions and tool changes go in as mid-conversation `role: "system"` messages, on the platforms that offer them.
- **Trim on the server.** Server-side compaction or context editing shortens the context, not client code.

None of this work is needed when Claude Code, claude.ai, Claude Managed Agents or the Claude Agent SDK manages the history.